While wiring up a lookup of his team's agents, a backend developer at a travel startup wonders whether he has to opt in to the agent beta himself, and how he would switch on one more beta for this lookup alone.

With the `anthropic_beta_agents` data source in the Anthropic Terraform provider, the first part is already handled: `managed-agents-2026-04-01` is always sent in the `anthropic-beta` header. He doesn't need to list it.

For extra values, the data source has an optional `betas` argument, a List of String. Its values are sent in addition to `managed-agents-2026-04-01` and whatever is in the provider's own `betas`, so they add to those values and do not replace them.

```hcl
variable "extra_betas" {
  type = list(string)
}

data "anthropic_beta_agents" "all" {
  betas = var.extra_betas
}
```